**Q: We set an inference region on our Terraform-managed Claude agent a while ago. If a teammate deletes that line and applies, am I right that the region is wiped rather than remembered?**

Yes, it is cleared. In the Anthropic Terraform provider's `anthropic_beta_agent` resource, `model.inference_geo` sets the geographic region for model inference. On update, `model` is a whole-object replacement, so omitting `inference_geo` clears the value. Once it is unset, requests fall through to the workspace's `default_inference_geo`. The neighboring fields behave differently: an omitted `effort` or a removed `speed` keeps its current value as long as the model `id` stays the same.